**Callbacks that never fire in a Zoom Video SDK Windows app**

When callbacks in a Zoom Video SDK for Windows app never fire, they may be sitting in a queue with nothing to deliver them. The Zoom plugin's `video-sdk/windows` skill explains that the SDK passes callbacks through the Windows message pump, so an application lacking that pump leaves them queued indefinitely. The skill attributes 99% of "callbacks not firing" issues to this cause. The missing piece is the Windows message loop, which the skill describes as mandatory.